**Q: How does Claude Mythos 5.1 differ from Claude Fable 5.1, and should a verified org still build on it?**

Claude Mythos 5.1 (`claude-mythos-5-1`) is the same model as Claude Fable 5.1, with matching capabilities, limits, per-token pricing and API behavior, apart from one exception. Its history-editing check, which concerns edits to earlier turns that invalidate thinking blocks, is enforced by default on the Claude API, Vertex and Foundry.

Access is narrower too. Only verified organizations are offered Claude Mythos 5.1, and it is not offered on Claude Platform on AWS. It is now the previous Mythos, so for new work prefer `claude-mythos-5-2` where your organization has access to it, and use `claude-fable-5-2` otherwise.